The ticket-triage skill is one piece of the customer-support plugin, which Anthropic publishes in its GitHub repository anthropics/knowledge-work-plugins. Its job is to categorize, prioritize and route an incoming support ticket or customer issue. The result of running it is a structured triage assessment, and that assessment includes a suggested initial response for the customer. The skill's instructions live in the file `customer-support/skills/ticket-triage/SKILL.md`.